# On-call checklist: 400 errors on `thinking` block signatures

Trigger: Claude API requests to a model with preserved thinking, such as `claude-opus-5-5`, fail with ``Invalid `signature` in `thinking` block. The block is bound to a different conversation.``

**1. Confirm that the code is yours.** Someone using an app they don't control has one path: begin a fresh conversation and notify the maintainer.

**2. Rule out the exceptions.** Did the error start after a secret, personal data, or injected text was removed from the history? Do the requests turn thinking off? If either answer is yes, skip steps 3 and 4 and remove the thinking by hand.

**3. Stop the errors.** Add this to requests in the affected conversations:

```json
{
  "thinking": {
    "type": "adaptive",
    "block_binding": {
      "prefix_mismatch_behavior": "drop_block"
    }
  }
}
```

Send the beta header `anthropic-beta: thinking-binding-controls-2026-08-01` with it. In an SDK, that means calling the beta Messages method and passing the beta. If the response still asks for the header, it isn't arriving.

**4. Verify.** The next request should succeed, with one `input_transformations` entry for each thinking block the API dropped. Thinking produced after the change survives on later requests. Watch spending, latency and answer quality, because dropping thinking can affect all three.

**5. Find the change before closing the ticket.** Read the error to the end, since it can name what changed. To locate the code, update Claude Code from the shell:

```text
claude update
```

Then, inside Claude Code in the repository, run:

```text
/claude-api preserved-thinking-migration
```

Searching by hand is also possible.